**Decision guide: choosing a Devices endpoint in the Zoom Meetings API**

The Devices tag has 13 operations in the Meetings reference that ships with the partner-built Zoom plugin in Anthropic's anthropics/knowledge-work-plugins repository. The right one depends on what the request acts on.

**If the target is the device collection:** `GET /devices` lists devices and `POST /devices` adds a new one.

**If the target is one device with a known ID:** use `/devices/{deviceId}`. GET returns the device detail, PATCH changes the device, and DELETE deletes it.

**If groups are involved:** `GET /devices/groups` gets ZDM group info. To place a device in a group, send `PATCH /devices/{deviceId}/assign_group`, whose operation ID is spelled `assginGroup`.

**If the device's association has to change:** send `PATCH /devices/{deviceId}/assignment`.

**If the work concerns a Zoom Phone Appliance (ZPA):** five endpoints live under `/devices/zpa`.

- Assigning a device to a user or common area calls for `POST /devices/zpa/assignment`.
- Reading ZPA settings by user ID calls for `GET /devices/zpa/settings`.
- Upgrading ZPA firmware or the app calls for `POST /devices/zpa/upgrade`.
- Checking ZPA version info calls for `GET /devices/zpa/zdm_groups/{zdmGroupId}/versions`.
- Deleting a ZPA device by vendor and MAC address calls for `DELETE /devices/zpa/vendors/{vendor}/mac_addresses/{macAddress}`.

Deletion therefore has two routes, one keyed by device ID and one keyed by vendor plus MAC address.

**Whichever endpoint is chosen:** confirm its scopes first. The reference notes that Zoom defines scope names operation by operation, often with granular names, and says to check the operation's page on the Zoom API Hub for the exact scopes before implementing.